**Choosing a Claude Code workflow: planning-first or test-driven**

Claude Code multiplies the effort that a developer puts in, so more context and more structure produce better results. Two workflows provide that structure. Both open by giving Claude the files relevant to the feature, and both include a step in which Claude is told explicitly not to write code yet.

**Choose planning-first for a complex feature.** It has three steps:

1. Find the files that relate to the feature and ask Claude to read them.
2. Describe what you want built and ask for a plan, stating that no code should be written yet.
3. Once the plan is solid, ask Claude to implement it, drawing on the context and planning already completed.

**Choose test-driven development when robustness justifies extra preparation.** It has four steps:

1. Share the relevant files.
2. Ask Claude to think of test cases, again with the instruction to hold off on code.
3. Select only the tests that look relevant to your feature and have Claude implement those.
4. Ask for code that passes the tests. Claude iterates on its solution until they pass.

**The trade-off.** Test-driven development costs more effort up front. In return it dramatically increases Claude's effectiveness, and it helps ensure that the code is robust and covers edge cases that you might not have considered at the start. The two also differ in what guides the implementation: planning-first gives Claude a plan to follow, and test-driven development gives it a set of tests to satisfy.